**Pre-rotation checklist for the agent token signing key (self-hosted Claude Managed Agents)**

Agent tokens are the signed tokens that a self-hosted Claude Managed Agents server issues through its agent identity feature. The key set is the published collection of public keys for those tokens. Answer these four questions before you rotate the signing key.

1. **Where does the private key live?** The server takes it from exactly one place. `agent_identity.key_file` is a path to a PEM private key. `agent_identity.key_secret` names a secret in your secret manager that holds the PEM private key, and the name leaves off `secret_store.prefix`. `agent_identity.kms_key` points to a key management service: `provider` is `aws_kms` or `gcp_kms`, and `key`, which is then required, is an ARN on AWS or the resource name of a single key version on Google Cloud.

2. **Which extra public keys belong in the key set?** Put their PEM paths in `agent_identity.published_key_files`, the setting meant for rotation. The server does not start signing with a key because it appears there. Your web host sees the list only after you pass it to `export-issuer` and publish the resulting files again.

3. **How many URLs serve your keys?** The issuer's discovery document gives `<issuer>/.well-known/jwks.json` unless `agent_identity.jwks_uri` says otherwise. That override is only for a key set hosted away from the issuer URL, and `export-issuer` needs the value too. Every URL that serves keys needs the updated key set after each key change.

4. **How long do tokens already sent remain valid?** Each one holds until its `exp` claim. The gap between `iat` and `exp` is `agent_identity.token_lifetime`, which is `5m` by default. It can be no shorter than `limits.mcp_call_timeout` plus `1m` and no longer than `15m`.